A skill built from your own finished work captures more than you would likely dictate to Claude. A skill is a set of written instructions that Claude opens when a job matches it. After doing a piece of work well, ask Claude to work out the rules you followed and save them as a skill, because the work shows Claude things you would not have thought to write down.